**The other side conceded a fact at a hearing. Under the brief-section-drafter skill, can the statement of facts skip the record cite for that one?**

No. The skill, from the litigation-legal plugin in Anthropic's claude-for-legal repository, requires every fact in a statement of facts to cite the record, whether by a page and line reference, a docket entry or an exhibit. It says plainly that "or conceded" is not a substitute for a record cite. When a fact is established by a concession or a stipulation, Claude is told to cite the stipulation document or the hearing transcript where the concession was made. In your case, that means citing the transcript of the hearing.